**Adding a workspace without breaking production**

A travel booking site has a dozen services calling Claude with keys issued long ago. A new research agent should send its encrypted request data to the company's own cloud storage, and the lead developer has drafted a weekend plan to reissue every key in case the change disturbs them.

That plan isn't needed. The research agent calls for Enterprise Frontier Safeguards (EFS), a beta Zero Data Retention offering for eligible organizations. Because EFS on Claude Platform applies to a whole workspace, using it for some traffic means giving that traffic a separate workspace. Creating the new workspace leaves existing workspaces and their Developer API keys as they are. The twelve services keep sending their current keys, and only the research agent sends a Developer API key or workspace ID for the new EFS workspace.